**Q: `speed` on Messages in the Anthropic Ruby SDK: since which version?**

Since 1.80.0. That release of the Anthropic Ruby SDK, dated 2026-10-15, added the `speed` parameter to Messages together with `usage.speed`, so it covered both the request parameter and the usage field.

Two other changes shipped in 1.80.0. The `between_tools` value was added to the thinking types listed in model capabilities. The release also began returning a Console organization's usage-tier spend cap as a spend limit. That entry is read-only, so you can see the cap but not edit it.